**When to start painting a status line from a stream**

A streaming client on Claude Fable 5.2 using `display: "updates"` and the `thinking-display-updates-2026-08-18` beta can start showing a `thinking` block the moment one of its deltas carries text:

```json
{"type":"thinking_delta","thinking":"Tokens in auth.py last an hour. Checking whether session.py refreshes them."}
```

The `content_block_start` event gives no such signal, as its `thinking` and `signature` are both empty strings. A wait of several seconds beforehand is expected. A `signature_delta` comes next, and only later does the tool call's block open. Such a block is a progress update, Claude's note introducing the call.